Logging and abuse prevention are the reasons that network traffic leaving a cloud session's virtual machine passes through an intermediary on its way out. In Claude Code cloud sessions hosted by Anthropic, that intermediary is a security proxy. Outbound connections made from the session's VM travel through it.